Nadia, a cloud architect at a logistics company, is choosing which cloud platform her team will use to reach Claude. One planned feature has Claude looking up recent shipping news online before it writes a daily briefing.

That feature calls for the web search tool in the Messages API. It lets Claude search the web while working on a request and answer from what it finds, covering facts newer than its training. It is a server tool that runs on Anthropic's infrastructure, added through one entry named `web_search` in the `tools` list.

One caveat bears directly on Nadia's decision: not every cloud platform offers web search. Before the team commits to a platform or builds the briefing around this tool, she should confirm that the platform under consideration offers it.